Pickup cutoff times are already written down for a bakery chain's Claude-powered ordering agent: once in the holiday notes, once in the store list, once in the FAQ text. Eval transcripts show the agent never reaching any of them. The developer's instinct is to write a fourth, longer explanation.

The `/claude-api hillclimb` workflow, which improves an app round by round against a fixed eval, classes this as a structural failure: the content exists in the artifact being tuned, but the model didn't get to it. More of the same unreached content won't help, so the remedy is to reorganize. Duplicated facts can be consolidated into one table, which suits the scattered cutoff times. A monolith file can be split, or the routing to the content can be fixed. Adding content stays right only for an artifact gap, where the needed fact was absent altogether.